An engineer on a department's security team knows that single sign-on was reconfigured last week, yet the audit feed from Claude shows nothing about it. The cause is where the key was created. In the Claude for Government Compliance API, tenant event types such as `tenant.sso_configured`, `tenant.admin_added`, and `tenant.config_set` are returned only to keys created in the tenant admin portal. A key from the organization admin portal returns that one organization's events, regardless of who holds it.

A tenant administrator, the only role that can open the tenant admin portal, goes to **Settings > Admin API keys**, selects **Compliance activity feed** under **This key can read**, enters a name, clicks **Create key**, and copies the key before clicking **Done**. If the portal shows **Settings > Compliance API keys** instead, the new key needs only a name.